**Two seed companies merge, and so do their AI setups**

After a merger, one seed supplier reaches Claude through Google Cloud and the other through Microsoft Foundry. The combined team wants to share packaged planting guides and asks whether both setups can use them.

The guides are Agent Skills, reusable packages of instructions, metadata, and optional resources. The feature is stable on four platforms:

* Claude API
* Claude Platform on AWS
* Claude Models on Google Cloud (Anthropic managed)
* Microsoft Foundry (hosted on Anthropic)

Foundry carries two limits. Support covers only deployments hosted on Anthropic, so the team first confirms that its deployment is of that kind. Foundry also does not support the skill version download endpoint:

```
GET /v1/skills/{skill_id}/versions/{version}/content
```

Any shared tooling that downloads a Skill version's content through that endpoint has to leave the Foundry side out.